**Filling two shell variables by hand for an MCP tunnel**

With no setup component to write them to disk, the tunnel's domain and token must be copied by a person. That is the situation in the manual Docker Compose flow for MCP tunnels on Claude Platform (research preview). A value shaped like `abcd1234.tunnel.anthropic.com` goes into `TUNNEL_DOMAIN`, and the token goes into `TUNNEL_TOKEN`. In the Claude Console, look on the tunnel detail page for **Domain**, and click the eye icon beside **Token** to fetch the token.